The `CMA_STORE__CREDENTIALS_ENCRYPTION_KEY` entry is mandatory in the Kubernetes Secret that holds the keys of a self-hosted Claude Managed Agents server. The variable carries `store.credentials_encryption_key`, the key (32 random bytes in base64) that encrypts credentials stored in the PostgreSQL database. On Kubernetes the requirement is that the entry exists, so an empty entry counts and a missing one doesn't.